**Refresh returned 429 once, 503 another time. Safe to retry?**

For customer token refreshes in Linked billing (Claude Platform OAuth beta), a `429` from `auth.claude.com` revoked nothing. Wait at least as long as the `retry-after` header says, then send the refresh token again. When a `429` comes without that header, back off before resending.

A `503` needs a closer look. It is a refusal, which also revoked nothing, only when it carries both marks: a `retry-after` header and `"type": "error"` at the top level of the body. Handle such a refusal by waiting out `retry-after` and resending. If either mark is absent, treat the `503` like any other `5xx`: the refresh might have worked, so you send it once more, right away.